Cost figures and coordinates that were correct on Claude Opus 4.1, Claude Opus 4.5 or Claude Opus 4.6 should be verified again before you trust them on `claude-opus-5-6`. This recheck is for applications whose Messages API requests include images. It is one of the Claude Opus 5.6 migration steps specific to those three older Opus models and isn't listed for other starting points.